A platform engineer at a travel booking company has drafted her team's sign-off rules as a file on a feature branch. She wants to know what actually sets the automated approving in motion, and who can stop it if the team changes its mind.

For Claude Approvals, the public-beta agent in Claude Ship that applies a team's written approval policy, the trigger is a merge. Anthropic's announcement of November 23, 2026 says it starts when a policy file is merged to the repository's default branch. That differs from Code Review and PR Steward, which an admin turns on by repository in organization settings. An Owner can turn Claude Approvals off. The engineer should therefore treat merging her file as the start, and go to an Owner if the team wants the agent stopped.